**Briefing: PitchBook Premium for Deal and Fund Research in Claude**

**What it is.** Under the tagline "PitchBook data, embedded in the way you work.", PitchBook Premium brings private capital market intelligence from PitchBook into Claude. The listing is in the Claude marketplace at claude.com/marketplace/plugins/pitchbook. "Industry-leading" is PitchBook's own description of that intelligence.

**Who it serves and how.** The product is for PitchBook clients and runs on PitchBook's MCP (Model Context Protocol) server. Those clients can search and analyze firms, deals, funds and key players within their AI workflows. PitchBook says the benefits are actionable intelligence, market benchmarking and trusted insights for confident decisions.

**Deal tools.** Two tool names center on a deal. `pitchbook_get_deal_participants` is named for the parties involved, and `pitchbook_get_deal_cap_table` is named for the cap table, short for capitalization table.

**Investor tools.** An investor's funds correspond to `pitchbook_get_investor_funds`, and its investments correspond to `pitchbook_get_investor_investments`.

**Fund tools.** For a fund, `pitchbook_get_fund_lp_commitments` refers to commitments from LPs (limited partners), while `pitchbook_get_fund_portfolio_holdings` refers to what the portfolio holds.

**Predictor and estimates.** The tool set also includes `pitchbook_get_vc_exit_predictor`, a VC (venture capital) exit predictor, and `pitchbook_get_valuation_estimates`, a valuation estimates tool.